**Q: We've had the Claude Compliance API running for months. I figured that setup also gave us the analytics APIs, so I can reuse the key. Right?**

Plan on a separate setup. The two analytics APIs, the Claude Enterprise Analytics API and the Claude Code Analytics API, form a different family from the Compliance API. The families use different keys and are provisioned separately, so your compliance setup doesn't stand in for analytics provisioning, or the reverse. They also answer different questions: the analytics APIs report aggregated usage and cost, and the Compliance API returns records of individual events. A team that needs both kinds of data provisions both families.